**Troubleshooting: Auto or its usage data is missing in unified Claude**

Auto ("auto" in the model picker) is the beta model router for Enterprise plan organizations, which chooses a model and effort level per chat.

**Symptom: a member can't find "auto" in the picker.**

- *Wrong product.* The router exists only in the new unified Claude experience. It won't appear in the separate chat and Cowork products or in Claude Code.
- *Organization not eligible.* Some organizations don't get the router, among them those using zero data retention, a HIPAA-ready configuration, or customer-managed encryption keys.
- *Efficient mode is on.* A member whose role has Efficient mode enabled doesn't receive Auto. The two also can't both be on for the whole organization. Turn Efficient mode off and save before anything else.
- *Wrong role.* Open Organization settings > Members and confirm that the people testing have a "Custom" role.
- *Stale session.* Ask users to reload Claude after the router is enabled.

**Symptom: Analytics shows no usage or cost numbers.**

Look in the right place first: Analytics, then "Auto model" in the sidebar. If Auto was turned on recently, wait, because usage and cost data can need up to a couple of days to appear. If the page isn't offered at all, note that Analytics for Auto is unavailable for some organizations.

**Symptom: a member can't see their own Auto usage.**

Settings > Usage tells members how many of their chats used Auto in the last 30 days and what it picked. That view depends on Member analytics, so check that it is on.